The SumUp plugin for Claude bundles reference documentation for SumUp's server SDKs (software development kits). Its marketplace listing names seven of them: Node.js, Python, Go, Java, PHP, Rust and .NET. These server SDKs are one group within the 18 integration types that the plugin documents, alongside terminal solutions and online payment options.